# Questions and answers: where things live in a TypeScript MCP server

The answers use the weather server built on the TypeScript SDK for the Model Context Protocol (MCP), version 2.0.0 or higher. It has two tools, `get_alerts` and `get_forecast`.

**Where is the server created?**
Inside a function named `buildServer()`, whose return type is `McpServer`. The constructor takes a name and a version, and the same function goes on to register both tools on the new instance.

```typescript
import { McpServer } from "@modelcontextprotocol/server";

function buildServer(): McpServer {
  const server = new McpServer({
    name: "weather",
    version: "1.0.0",
  });
  // server.registerTool(...) for get_alerts and get_forecast
}
```

**Which code does the work when a tool is called?**
The tool execution handler does. It carries out the tool's logic, and in this SDK it is the async function handed to `server.registerTool()` as the last argument. For `get_forecast` it begins `async ({ latitude, longitude }) => {`.

**How does a client learn what the handler will return?**
It reads the tool's output schema, a zod `z.object({...})` that states the shape of the data. Individual fields can be explained with `.describe()`, as in `z.number().describe("Latitude the forecast is for")`.

**What does the forecast result contain?**
The top level has two numbers, `latitude` and `longitude`, and an array called `periods` that is sorted soonest first. Every period includes `name`, `temperature_unit`, `wind_speed`, `wind_direction` and `detailed_forecast` as strings. Its `temperature` is declared as `z.number().int()`, so the value must be a whole number.